**Q: As far as I know, the top-level system prompt is the only place for operator instructions in the Claude API. So changing the rules means rewriting it, right?**

There's a second place. On a Claude model that accepts system messages, you can put a new instruction in a message with `role: "system"`, and Claude reads it as coming from you, the operator:

```json
{
  "role": "system",
  "content": "Plan mode is off. You can edit files."
}
```

Use that route on models with preserved thinking, such as Claude Opus 5.6. Rewriting the top-level system prompt can invalidate the thinking Claude has already produced, which fails the prefix check and can return a 400 error. Send the same system prompt on every request, and append changes as system messages.